Cleaning up old records, the developer of a chess-coaching app wants to end exactly one billing link, the one whose ID sits in her database, and leave alone any link that the club has made since.

In Linked billing (Claude Platform OAuth, a beta that can change and might not suit production), that link is a connection. The Claude API's `POST /v1/user_profiles/{id}/unlink` is too broad: it ends every connection of the app on the profile, just like a revocation with `user_profile_id`. A revocation request to `auth.claude.com` with `connection_id` ends only that one. It uses the app's client authentication, a JWT client assertion, shown here in Python:

```python
import os
from pathlib import Path

import httpx2  # comes with the Anthropic SDK

assertion_file = Path(os.environ["CLIENT_ASSERTION_FILE"])

response = httpx2.post(
    "https://auth.claude.com/v1/oauth/revoke",
    json={
        "connection_id": "ocon_01HV9Z",
        "client_id": "clid_01ABcDeFgHiJkLmNoPqRsTuV",
        "client_assertion_type": "urn:ietf:params:oauth:client-assertion-type:jwt-bearer",
        "client_assertion": assertion_file.read_text().strip(),
    },
    timeout=10,
)
if not response.is_success:
    raise RuntimeError(f"Revoke failed: {response.status_code} {response.text}")

print(response.json()["revoked_connection_ids"])
```